**Reference card: which beta flag goes with which tool task**

Several tool features of the Claude Messages API differ in the opt-in that they need.

| Task | Beta flag | Condition |
|---|---|---|
| Add `input_examples` to a tool | none | user-defined and Anthropic-defined client tools only |
| Call remote MCP tools | `mcp-client-2025-11-20` | beta namespace |
| Pin an MCP server's tool list | `mcp-client-2026-09-15` | Claude API and Claude Models on Google Cloud (Anthropic managed) |
| Drop affected thinking blocks | `thinking-binding-controls-2026-08-01` | where the platform offers it |

**Examples.** `input_examples` holds sample calls and is a regular field on a `tools` entry, so it needs no beta header or beta namespace. Server tools and the computer use and browser use toolsets do not support it.

**Remote tools.** The MCP connector, which lets Claude call tools on a remote MCP server, is reached through `client.beta.messages.create(...)`. Python passes `betas=["mcp-client-2025-11-20"]`. Go passes `anthropic.AnthropicBetaMCPClient2025_11_20`, and the older `...2025_04_04` constant is deprecated.

**Pinning.** Multi-turn code needs protection because Claude Opus 5.6, Claude Sonnet 5.6, Claude Fable 5.2 and Claude Mythos 5.2 regard a change in a server's tools as a history edit, which can make the next request return a 400. The flag `mcp-client-2026-09-15` replaces `mcp-client-2025-11-20` and goes on every request. Each assistant message is sent back exactly as received, including its `mcp_tool_listing` blocks.

**Dropping.** On platforms other than those two, the pinning flag is unavailable. There the request sets `thinking.block_binding.prefix_mismatch_behavior: "drop_block"` under its own beta, and the thinking blocks affected by the tool change are discarded.